**For a Zoom Contact Center app in the Zoom Client, listening for engagement status changes is the only subscription I need, right?**

No, status is only one of the two named subscriptions. According to "Web Lifecycle and Event Model", the Contact Center web reference in the partner-built Zoom plugin for Claude, an app running in the Zoom Client subscribes to both `onEngagementContextChange` and `onEngagementStatusChange`. The first covers changes to the engagement context and the second covers changes to the engagement status.

The reference lists a third item, variable change events, and marks it as optional. Subscribing is the fourth step in that runtime's lifecycle. It follows configuring SDK capabilities, reading the running context, and reading the engagement context and status.